A newly hired finance analyst hears that his team is selling off one of the company's business units. While browsing the Claude marketplace he sees an Intralinks product and is unsure what it is, or whether it covers sales of a unit as well as purchases.

According to its Claude marketplace listing, DealCentre AI is Intralinks' AI-enabled dealmaking platform. The listing names three uses: M&A due diligence, divestitures, and other secure financial transactions. His team's sale of a business unit is a divestiture, so it falls among the named uses. The platform is Intralinks' own, and the marketplace entry, Intralinks DealCentre AI, is an MCP server (a connector that supplies tools to Claude) linking Claude directly to a user's deals on that platform.